The reordering is finished on a public library's reading-recommendation bot. House rules come first, the patron's reading list for the session comes next, and the newest question is last. What remains before Claude can reuse the steady parts?

Two steps of the Claude API prompt caching workflow are left once rendered order matches stability order.

First, place breakpoints at the stability boundaries. A breakpoint is a content block marked with `"cache_control": {"type": "ephemeral"}`, and a boundary is where content that changes rarely gives way to content that changes more often. Here, one falls after the house rules and another after the reading list.

Second, audit the code for silent invalidators, meaning small variations that alter the prefix's bytes unnoticed. A timestamp, reordered JSON keys or a different tool in `tools` invalidates every breakpoint at or after the position where it appears.